**`x-amz-security-token` in List Sessions (Amazon Bedrock)**

`x-amz-security-token` is the header that carries the AWS session token in the curl example for List Sessions, the beta Claude Managed Agents endpoint on Amazon Bedrock. It is sent in addition to the access key ID and secret access key used for AWS Signature Version 4 (SigV4) signing:

```bash
--aws-sigv4 "aws:amz:$AWS_REGION:bedrock" \
--user "$AWS_ACCESS_KEY_ID:$AWS_SECRET_ACCESS_KEY" \
-H "x-amz-security-token: $AWS_SESSION_TOKEN"
```

The header's value is read from the `AWS_SESSION_TOKEN` shell variable.